The `validate()` call changes when the Anthropic Java SDK examines a response's types. Chained after `create(...)`, it checks on the spot that the entire response is well-typed. Left off, the SDK's default applies: a Claude API response that doesn't match the expected type causes no exception on arrival, and `AnthropicInvalidDataException` is thrown only if code directly accesses the property. Here `client` is an `AnthropicClient` and `params` is a `MessageCreateParams`:

```java
import com.anthropic.models.messages.Message;

Message message = client.messages().create(params).validate();
```